**If I call `await next(e)` inside `tool.check` in a Claude Code mod, will the user get a permission dialog in the middle of my hook?**

They won't. No permission prompt appears while `next(e)` runs in a `tool.check` hook, the handler for the event where Claude Code decides whether a tool call may run. The call resolves to Claude Code's own decision: an object whose `decision` field is `allow`, `ask`, or `deny`.

That lets your hook see what Claude Code would do before choosing whether to step in:

```javascript
on('tool.check', async ($, e, next) => {
  const decided = await next(e)
  $.ui.log('Claude Code decided: ' + decided.decision)
  return decided
})
```

Returning `decided` as it came leaves the decision alone. `$.ui.log` adds a dim line to the transcript that Claude doesn't read.